**Retrieving data after a Zoom meeting has finished**

After a meeting ends, an app can ask the Zoom Meetings API who took part with `GET /past_meetings/{meetingId}/participants` (`pastMeetingParticipants`). Q&A comes from the `/qa` sub-path (`listPastMeetingQA`), poll results from `/polls` (`listPastMeetingPolls`), and past meeting instances from `/instances` (`pastMeetings`), each with `GET`. General details are returned by `GET /past_meetings/{meetingId}` itself, operation ID `pastMeetingDetails`. The Meetings reference in the Zoom plugin for Claude, in anthropics/knowledge-work-plugins, shows all of them sharing the prefix `/past_meetings/{meetingId}`.